A café owner watches the first cut of his ad and feels the first few seconds drag, but he cannot say which technical change would fix them. In Runway Agent he does not need to. Users give notes the way they would to an editor, and "make the opening punchier" is a valid one. Claude, the agent's reasoning layer, draws on the Runway skill to turn each note into a change, and it proposes options that fit the format. A skill is guidance written by Runway's in-house Technical Artists, holding their best practices and quality bar for one type of output. The café owner types his note in plain words and looks over the options that come back.